The tax-season-organizer skill in Anthropic's Small Business plugin lists these federal income tax brackets for a single filer in the 2025 tax year:

| Taxable income | Rate |
|---|---|
| USD 0 – USD 11,925 | 10% |
| USD 11,926 – USD 48,475 | 12% |
| USD 48,476 – USD 103,350 | 22% |
| USD 103,351 – USD 197,300 | 24% |
| USD 197,301 – USD 250,525 | 32% |
| USD 250,526 – USD 626,350 | 35% |
| Over USD 626,350 | 37% |

The skill warns that these are 2025 figures and must be checked against the year the owner is asking about.